Users of an open-source note-taking plugin bring their own Claude API keys. As a courtesy, the maintainer decided to pay for second attempts: when `claude-opus-5` refuses a user's request, the plugin resends it to another model on the maintainer's key.

The plan collides with fallback credit, the beta feature (header `fallback-credit-2026-07-01`) whose token, returned with a refusal, keeps the retry from paying to cache the conversation twice. The user's key and the maintainer's key belong to different organizations, so the retry fails with a 400 `invalid_request_error`:

```text
fallback_credit_token: does not belong to this organization
```

To redeem the token, the plugin must send the retry with the same credentials as the refused request, in this case the user's own key. On Amazon Bedrock and Claude Models on Google Cloud (Google managed), the same error ends with `this account` instead.